A cookware seller has a photo of a presenter in a kitchen and a finished script. She wants a tall, phone-shaped clip with no background music and no captions, and she asks how such a prompt is laid out. The QuickDesign skill (quickdesign plugin, anthropics/claude-plugins-community) gives Claude this template for a scripted video prompt:

```
@Image1 in the same setting. Standing at the kitchen counter.
The person says: "<full script verbatim>".
No music score. No subtitles or on-screen text.
Vertical 9:16 format.
```

The first line refers to the reference image as `@Image1` and describes the setting. The second line holds her whole script unchanged as quoted speech, with the gender-neutral subject that the skill uses by default. The third line rules out a music score, subtitles and on-screen text, and the last line sets the vertical 9:16 format.